**Stop Claude from publishing SharePoint pages but keep file saving**

An organization may want Claude to go on saving files through the local Microsoft 365 connector in Claude Desktop 19.9903.0 or later, without publishing HTML pages on SharePoint sites. Blocking one tool in the connector entry's `toolPolicy` does this, at the cost of losing the SharePoint list tools as well:

```json
{
  "toolPolicy": {
    "sharepoint_get_lists": "blocked"
  }
}
```

If a prompt before each publish is enough, give the value `"ask"` to the two tools that save the page, `sharepoint_upload_file` and `sharepoint_update_file`. Both need the setting.